# Worked example: reading one Claude Code runner's lifecycle counters

A team on an Enterprise plan uses the public beta of Claude Code self-hosted environments, which is also open to Team plans. One of its runners, the process that executes cloud sessions as child processes on the team's host, runs with `--capacity 4`, a `--drain-grace-sec` above `0` and a `--kill-session-after-min` limit. It is on v2.1.260. A Prometheus scrape returns:

| Counter | Value |
| :- | :- |
| `sessions_started_total` | 12 |
| `sessions_completed_total` | 7 |
| `sessions_failed_total` | 1 |
| `sessions_interrupted_total` | 1 |

**How many sessions are running?** Each spawned child adds one to `sessions_started_total`, and each exit adds one to exactly one of the other three counters. So 12 − (7 + 1 + 1) = 3 session children are running now.

**What could the single interruption be?** The runner uses `sessions_interrupted_total` when it terminates a child for an operational reason that counts as neither a session success nor a runner fault. No drain has happened on this host, and the team finds a session that reached its `--kill-session-after-min` limit and was still on the runner when the `SELF_HOSTED_RUNNER_MAX_LIFETIME_GRACE_MS` grace window ended. The runner terminated it. A session released at the limit would have counted as completed.

**What happens in a rolling restart?** A Kubernetes rolling restart sends `SIGTERM`, which is one example of a drain. Any child that the runner terminates in the drain is added to `sessions_interrupted_total`.

**Would an older runner show the same numbers?** Not necessarily. Before v2.1.260, the runner terminated every session that reached its `--kill-session-after-min` limit and counted each one as interrupted.